**Q: I want to look over and tweak the rewritten schema before it reaches Claude. Will `client.messages.parse()` in the Python SDK let me do that?**

Reach for `transform_schema()` instead. Both are involved in structured outputs, where Claude's response follows a JSON schema, but they stop at different points. `client.messages.parse()` sends the transformed schema to the Claude API. `transform_schema()`, from the `anthropic` package, sends nothing: it takes a raw JSON schema or a Pydantic model, moves constraints the API doesn't support into field descriptions, and hands the transformed schema back to you. That gap is where your edits go. When the schema reads the way you want, pass it to `client.messages.create()` under `output_config`, with `"format": {"type": "json_schema", "schema": ...}`.